`invalid_request_error` with the message "In order to access this model, your organization or workspace must have data retention enabled." is a configuration error on Claude Platform. Fable 5/5.1/5.2 and Mythos 5/5.1/5.2 require 30 days of data retention. If the organization or workspace uses zero data retention (ZDR), or any period under 30 days, all requests to those models get this 400, including perfectly valid ones. ZDR is possible only with express authorization from Anthropic. Look at the retention configuration first, before debugging the request body.